Render's official MCP server, listed as a connector in the Claude marketplace, can update two kinds of settings for a user's Render infrastructure: environment variables and compute plans. AI apps and agents make these updates through natural language, scoped to a workspace that the user chooses. For environment variables, the tool is `update_environment_variables`.